# Reading `ant --debug` output line by line

`ant` is the command-line interface for the Claude API. Its global `--debug` flag prints the exact HTTP request and response for a command, with both headers and body. This worked example places the flag before the resource and action of a command that lists agents:

```bash
ant --debug beta:agents list
```

The output begins as follows:

```text
GET /v1/agents HTTP/1.1
Host: api.anthropic.com
Anthropic-Beta: managed-agents-2026-04-01
Anthropic-Version: 2026-10-21
Authorization: Bearer <REDACTED>
...
```

The first two lines identify the call. Listing agents is a `GET` request to the path `/v1/agents` over HTTP/1.1, and the host that receives it is `api.anthropic.com`.

The third line is a header that nobody typed. Agents are a beta resource, which is why the command carries the `beta:` prefix, and commands under that prefix send the beta header for their resource automatically. For `beta:agents list`, the value shown is `managed-agents-2026-04-01`.

The fourth line carries the API version. In this run, the CLI sent `Anthropic-Version: 2026-10-21`.

The fifth line shows how the request authenticates: a Bearer credential in the `Authorization` header. The key itself is absent, because the CLI redacts API keys in debug output and prints `<REDACTED>` in their place.

The trailing `...` marks where this excerpt stops. A full run also includes the response from the API, with its headers and its body.